Hamid has finished a dashboard mockup for the dental practice where he manages the front office. The practice owner wants to see it before Friday and has asked for something she can open from an email attachment.

Subframe, the design plugin in the Claude marketplace that Hamid used, can export work as a file for sharing a design with someone. The export applies to a page or to a component, so he can send the whole dashboard page or a single piece of it, such as an appointment card. Three formats are available: PNG, JPG and PDF. Hamid might choose PDF for the full page and PNG or JPG for an image of the one component. This export is a separate option from having a coding agent implement the design in a codebase.